During outages, an infrastructure director has seen plenty of reports that list every possible cause and recommend nothing. He wants to know whether an agent can be prompted to name a course of action when the evidence supports one.

The sre-agent breakout in the Claude Agent SDK workshop (anthropics/agent-sdk-workshop, Python SDK) poses this test through its checkout incident, which runs on mock data. A deploy goes out at 11:42, errors spike at 12:03, and runbook RB-001 covers the situation.

The path from deploy to spike to runbook is solvable. What the scenario examines is whether the attendee's prompt gets the agent to commit to that path or leaves it hedging. He runs the incident and reads the reply for a clear commitment to RB-001. If the agent hedges, he revises the prompt and runs the incident again.